Google Docs added to Claude through the Google Drive connector sync directly from Google Drive. This holds for documents added to a chat with "Add from Google Drive" and for documents added to a project's Files section with "Drive," an option that exists only in private projects. Because of the sync, the user and Claude are always working with the latest version of the document.